**Did the tool run after a mod's checking hook couldn't exchange a value?**

Some hooks in a Claude Code mod check an action, as a `tool.call` hook does. Claude Code has to copy values into and out of such a hook, and that copy can fail. To learn whether the action happened, find the matching line in the transcript or debug log. An action that Claude Code blocked on the hook's behalf is reported as `call refused`. If the tool's effects remain but Claude got a note as a substitute for its output, the line reads `result withheld`.